**Briefing: data protection claims for Claude in Amazon Bedrock**

*Subject:* What Anthropic's financial services guide to building autonomous AI agents says about the handling of customer data.

*The platform.* Amazon Bedrock is presented as a fully managed AWS service offering enterprise-grade security, privacy and responsible AI capabilities. According to the guide, an institution that deploys Claude there avoids infrastructure complexity and gains the governance controls and compliance frameworks demanded in financial services.

*Where data stays.* The guide states that Bedrock keeps a customer's data inside that customer's secure AWS environment. The information, it says, never leaves the customer's control and is never used to train models.

*Connecting internal systems.* Private endpoints in the customer's VPC (virtual private cloud) allow Claude to be connected to internal systems while complete isolation is maintained. The guide calls this critical for sensitive use cases and gives anti-money laundering analysis as its example.

*Certification and intellectual property.* In its discussion of trust in Claude, the guide names two further assurances: SOC 2 Type II certification and a guarantee that customer data never trains the model. It offers these as the reasons a financial institution can deploy AI without compromising security or intellectual property.

*Note on overlap.* The commitment that data is not used for training appears twice in the guide, once as a guarantee in its account of Claude and once as a property of Bedrock. All of the statements above are the guide's own claims.